**Every opened phase gets closed in a Managed Agents workflow run**

Phases in a workflow run (background work an agent starts in the beta Claude Managed Agents API) are never left open: each `workflow_run.phase_started` event is paired with one closing event before `workflow_run.status_ended`, even if the run's end is what closes the phase. The pair is linked by `phase_started_id`. A closed phase should not be read as finished work, since neither completion nor cause is reported. The closing event is `workflow_run.phase_ended`.